Omar's product manager keeps feature specs in Notion, and Omar has been copying paragraphs from there into Claude Code whenever he starts a task. He has no command-line tool for that system that Claude could call.

A CLI is usually the easiest route into an outside system, but where none exists, Claude Code connects through MCP, an open standard under which a server gives Claude tools for that system. Omar adds the server from his shell:

```bash
claude mcp add --transport http notion https://mcp.notion.com/mcp
```

To confirm it's there, he starts a new Claude Code session in the project where he ran that command and types `/mcp`, which shows the server. One cost to keep in mind: each connected server puts its tool names and instructions into the context.